**`budget` set to null: deployment versus session**

`"budget": null` clears a spend cap in Claude Managed Agents (beta), but what can follow depends on the resource. A deployment whose budget was cleared can be given a budget again later. A session cannot: re-adding a budget after removal returns a 400 error, and so does adding one to a session created without a budget. The null value is written as follows:

| Client | Syntax |
| --- | --- |
| Python | `budget=None` |
| TypeScript | `budget: null` |
| Ruby | `budget: nil` |
| CLI | `--budget null` |